"Customer support agent" labels the Claude Platform use-case guide about chatbots for support work. It explains how to build chatbots with Claude that are intelligent and context-aware, with the aim of enhancing customer support interactions. This production guide is separate from the ticket routing guide, whose subject is classifying and routing support tickets rather than building a chatbot.